Tomás bundles a local Node MCP server, a remote MCP connection, and a language server in one Claude Code plugin. He needs to know where he can write the install path without typing it out.

The fields that resolve `${...}` path variables depend on the kind of server:

- MCP `stdio` servers: `command`, `args`, and `env`.
- LSP servers: `command`, `args`, `env`, and `workspaceFolder`.
- MCP `http`, `sse`, and `ws` servers: `url`, `headers`, and `headersHelper`.

MCP `stdio` and LSP server processes also get `CLAUDE_PLUGIN_ROOT` (the installed plugin's path), `CLAUDE_PLUGIN_DATA` (storage kept across updates), and `CLAUDE_PROJECT_DIR` (the project root) in their environment. His local server can be declared like this in `plugin.json`:

```json
{
  "mcpServers": {
    "inventory": {
      "command": "node",
      "args": ["${CLAUDE_PLUGIN_ROOT}/server.js"]
    }
  }
}
```